**disableWorkflows managed setting**

`disableWorkflows` is a managed setting that turns off Claude Code dynamic workflows for an entire Claude Enterprise organization. Dynamic workflows let Claude carry large engineering tasks from start to finish in one session, and they are on by default. Add this entry to the managed settings in `managed-settings.json`:

```json
"disableWorkflows": true
```

An owner can also disable the feature across the organization by going to Organization settings > Claude Code and toggling Workflows off.